**Q: My teammate is on leave and owns a standalone Claude Design project we need in Claude. Can someone reassign it to me so I can move it?**

It can't be given to someone else, and only its owner can move the original on its own. If you can open the project in standalone Claude Design, move a copy instead. Open the menu next to the project's name, choose "Duplicate project," and then move your copy. You own that copy, so share it again in Claude.

Timing matters: make the copy before the original moves, because a moved project can't be duplicated in the standalone version. An organization owner's "Move everything" also moves the original.